A technical writer records terminal sessions for tutorials and wants Claude Code's output without clickable links. Months ago she tried setting an environment variable to false, saw that links were switched on, and gave up on it.

She had hit behavior that Claude Code 2.1.314 changed on October 30, 2026. Before that release, `FORCE_HYPERLINK=false` turned hyperlinks on. The release changed it to turn them off, and the values `no` and `off` got the same fix. On 2.1.314 or later she can start Claude Code like this:

```
FORCE_HYPERLINK=false claude
```

`FORCE_HYPERLINK=no` and `FORCE_HYPERLINK=off` have the same effect. Anyone who set one of these three values in the past and got used to seeing links should expect them to disappear after updating. Running `claude --version` shows which behavior applies.